After updating Claude Desktop on his Mac, a freelance translator opens the app and is greeted by a prompt about turning on shortcuts. He has wanted a faster way to ask Claude about a phrase while staying in his editor, and this prompt offers exactly that. It sets up quick entry, the feature that opens Claude from any app on macOS 12 or later, and it appears the first time the updated version is opened.

To enable the chat shortcut, he checks the box for **Turn on shortcut**, clicks "Continue," and then double-taps the Option key to test it. A text box should open where he can type a message and start a new chat. Later changes are made in **Settings > Desktop app**, or in **Settings > System** under **This computer** in the older Settings layout.